The Claude Security plugin for Claude Code runs both scans and fixes in the user's session, under the user's permissions, and adds no isolation of its own. The directory's `.git/config`, its `.claude/` settings and hooks, and its `CLAUDE.md` apply exactly as in any other session. That makes the plugin a natural fit for code the user controls. For a repository that isn't trusted, such as a third-party dependency or an unfamiliar repository, Anthropic suggests running the whole session inside sandbox-runtime (github.com/anthropic-experimental/sandbox-runtime).